A new engineering lead is customizing a Claude plugin for her team in her first week, and the plugin needs to name the place where the company keeps its code. The cowork-plugin-customizer skill in Anthropic's knowledge-work-plugins repository has a reference file, search-strategies.md, with query patterns for gathering this kind of organizational context. For source control, it suggests two searches:

```
"GitHub" OR "GitLab" OR "Bitbucket"
"pull request" OR "merge request"
```

The first search looks for three products by name. The second looks for phrases used in code review, which can match a discussion in which nobody names the product. In the results, the reference says to look for repository links and for mentions of CI/CD (continuous integration and delivery). A link to one of her team's repositories is the kind of clue that would identify the tool.